Adding `include_inherited=true` to a workspace list request in Claude Platform's Rate Limits API reveals the values that the workspace inherits from its organization. Without it, the response lists only the workspace's overrides. In the Anthropic Python SDK, with Admin API credentials:

```python
client = anthropic.Anthropic()

rate_limits = client.organization.workspaces.rate_limits.list(
    "wrkspc_01JwQvzr7rXLA5AGx3HKfFUJ",
    include_inherited=True,
)
```

Querying the organization endpoint is the other way to see those inherited values.